Two teachers at a school network each deleted a lesson-planning project on the same day. The developer's internal catalog shows one as deleted with a date, while the other simply vanished from the feed.

Both outcomes are expected from the Claude Compliance API, which serves Claude Enterprise organizations through a Compliance Access Key with `read:compliance_user_data`. A classic project, which bundles chats, remains listed after a user deletes it, with `deleted_at` set. A project in the new projects experience, one ongoing conversation coordinated by Claude, behaves differently: after a user deletes it, the API stops returning the project and its files, and its sessions are deleted along with it.

So `deleted_at` can't be the catalog's only signal. Store each project's `is_coordinated` value, compare complete list runs, and expect deleted projects where it was `true` to be absent.